**Letting an agent split work among copies of itself**

An agent in Claude Managed Agents (beta) can have duplicates of itself handle parts of a job. These duplicates follow any agent configuration overrides given at session creation, just as the session's agent does, whereas an entry that references an agent by ID is left untouched by them. The entry that enables this is `{"type": "self"}`. Below, overrides reach the second entry and not the first:

```json
"predefined_agents": ["agent_01J8XkN5uT3vHpLqRfWdY2", { "type": "self" }]
```

Amazon Bedrock doesn't provide the `multiagent_20261001` type that holds this list.